If an MCP (Model Context Protocol) server wants a value between 0 and 100 from the user, with 50 as the default, it can put this property in the `requestedSchema` of a form-mode `elicitation/create` request:

```json
{"type": "number", "title": "Display Name", "description": "Description text", "minimum": 0, "maximum": 100, "default": 50}
```

Only `type` is mandatory, and it may be `"integer"` instead of `"number"`. The bounds, default, title and description can each be left out. The 2026-07-28 MCP specification calls this definition `NumberSchema`.